# Test plan: fixtures for an Inference hooks prompt frame parser

A parser for Inference hooks (available to Claude Enterprise organizations only) should be tested against the variation that the prompt frame allows. The prompt frame is the JSON body that Anthropic posts to your AI security server to obtain an allow or deny verdict. Begin with a baseline holding all nine fields:

```json
{
  "type": "prompt",
  "request_id": "req_abc123",
  "tenant_id": "11111111-1111-1111-1111-111111111111",
  "actor": {
    "type": "user",
    "id": "user_01AbCdEfGhIjKlMnOpQrStUv",
    "email_address": "alice@example.com",
    "groups": [{ "name": "Finance" }]
  },
  "source": { "application": "claude-ai", "client": "web" },
  "session_id": "22222222-2222-2222-2222-222222222222",
  "model": "claude-sonnet-4-5",
  "messages": [
    { "role": "user", "content": [{ "type": "text", "text": "Draft an agenda." }] }
  ],
  "metadata": {}
}
```

Derive these cases from it.

* **Null actor fields.** `actor` is the principal the request is attributed to, discriminated on `type` (`"user"`). Set `id`, `email_address`, and `groups` to null one at a time, since each can be null.
* **Repeat account.** Submit two frames with the same `actor.id` and confirm that they map to one account; this tagged identifier is stable across requests.
* **Null model.** `model` is the public model identifier only when available.
* **Longer transcript.** Add earlier turns, because `messages` covers the conversation up to the current model call.
* **Origin.** Assert that `source.application` is read as the Claude product and `source.client` as the kind of app.
* **Metadata variants.** Remove `metadata`, leave it empty, and add an unfamiliar string key with a string value. The map is reserved and sent empty today, and the parser should tolerate all three while requiring nothing from it.